# Lab: what can still move after a Claude Managed Agents session starts

**Aim.** Learn which parts of a GitHub mount are settled at creation. The code is TypeScript and uses the `client.beta` namespace.

**Part 1. Mount two repositories.** A session supports several repositories, with one `github_repository` entry in `resources` for each. Every entry needs its own `type`, `url` and `authorization_token` (a GitHub Personal Access Token).

```ts
const session = await client.beta.sessions.create({
  agent: agent.id,
  environment_id: envId,
  resources: [
    {
      type: 'github_repository',
      url: 'https://github.com/owner/billing',
      authorization_token: process.env.GITHUB_TOKEN,
    },
    {
      type: 'github_repository',
      url: 'https://github.com/owner/schemas',
      authorization_token: process.env.GITHUB_TOKEN,
      mount_path: '/workspace/shared',
    },
  ],
});
```

*Predict the paths.* The first entry omits `mount_path`, so the default `/workspace/<repo-name>` gives `/workspace/billing`. The second is cloned to `/workspace/shared`.

**Part 2. Record the resource IDs.** Each mounted repository has an `id`, returned when the session is created. If it was not recorded then, `resources.list()` supplies it.

**Part 3. Rotate one token.** While the session is running, call:

```ts
await client.beta.sessions.resources.update(billingResourceId, {
  session_id: session.id,
  authorization_token: replacementToken,
});
```

The first argument is the resource `id` from part 2. The session's ID goes inside the object.

**Part 4. Swap `schemas` for another repository.** No update does this. Repositories are attached for the lifetime of the session, so the answer is a fresh `client.beta.sessions.create` call with a different `resources` list.

**Result.** Tokens can change on a live session. The set of mounted repositories cannot.